**Q: I assumed the claude-for-legal Product Counsel Plugin was only for lawyers. Our PMs and marketers wouldn't touch it, would they?**

They would. The Product Counsel Plugin in Anthropic's claude-for-legal repository is meant for four roles, and two of them are product managers and marketing. Product managers use it for self-serve "is this a problem?" triage, and marketing uses it for claims review before ship. On the legal side, product counsel handle launch review, feature risk assessment and calibration maintenance, meaning upkeep of the company's risk calibration. The general counsel (GC) or legal leadership use it for feature risk assessments on escalated items. Whoever runs it, the output is a draft for attorney review.